**Q: Getting `invalid_request_error` on the Claude API user profile list after adding the status filter. I send `anthropic-beta: user-profiles-2026-09-04`. Why?**

That beta header is the cause. On the beta List User Profiles endpoint, `GET /v1/user_profiles`, the `enforcement_status[]` query parameter filters profiles by enforcement status (`unrestricted`, `pending`, `restricted` or `banned`). The parameter is rejected with `invalid_request_error` under the `user-profiles-2026-09-04` beta header and under earlier ones.

As long as your request carries one of those header versions, you cannot use the filter, whichever valid status you pass. Check the `anthropic-beta` value that your client sends, including any value pinned in shared configuration, before you suspect the spelling of the status.